**How do I make a Claude Managed Agents session use an exact commit of my GitHub repo instead of whatever is on main?**

Set `checkout` on the `github_repository` entry in the session's `resources` array. In the Managed Agents beta it takes two shapes: `{type: "commit", sha: "..."}` for an exact commit and `{type: "branch", name: "..."}` for a branch.

```json
{
  "type": "github_repository",
  "url": "https://github.com/owner/repo",
  "authorization_token": "ghp_...",
  "checkout": { "type": "commit", "sha": "..." }
}
```

Replace the `sha` placeholder with your commit hash. For a branch, write `"checkout": { "type": "branch", "name": "main" }`. If you leave `checkout` out, the session gets the repository's default branch, whichever branch that is.